One tweak is all a sports league's fixture-update agent requires: Claude should stop being offered right-clicks, which the team's automation never implemented. The developer fears having to spell out settings for every other action too.

The browser use toolset on the Claude API needs only the change. Its `configs` object uses member names as keys, and any member that is omitted keeps its default:

```json
{
  "type": "browser_toolset_20260801",
  "configs": { "right_click": { "enabled": false } }
}
```

Each value accepts two fields. `enabled` decides whether the member is offered to Claude; it defaults to `true`, except for `javascript_exec`, `file_upload`, `read_console` and `read_network`, where it defaults to `false`. `defer_loading` defaults to `false` and controls whether the toolset's definition is deferred for tool search; it must resolve to one value across all enabled members. The executor still answers a stray `right_click` call with an error result.